The coordinator of a volunteer food bank wants a blank log that shift leaders will complete each week, and she worries they won't know where to type or in what format. Anthropic's xlsx skill, Claude's spreadsheet instructions in the anthropics/skills repository, addresses this case. A workbook that Claude creates for someone to fill in needs two things: a short legend naming which cells to edit, and one example row of realistic values showing the expected format. The rule is limited to workbooks Claude creates. If the coordinator instead hands over last year's log and asks for an extra column, that is a file Claude was asked to edit, and the skill says never to add such an example row to it.